**Does `state` have to be a nested object when I update Compliance Settings, or can I just pass a string?**

Either works in the request. The `state` body parameter (`ComplianceSettingsStateParam`) of the Claude API's `POST /v1/organizations/compliance_settings` endpoint accepts the object form, `{"type": "enabled"}` or `{"type": "disabled"}`, and it also accepts the string shorthand `"enabled"` or `"disabled"`. These two bodies ask for the same thing:

```json
{"state": {"type": "enabled"}}
```

```json
{"state": "enabled"}
```

The response does not mirror your choice. It always returns the canonical object form, so code that reads the result should look at `state.type` even when the request sent a plain string.